After a podcast episode on home fermentation, the host wonders how his email audience responded and would like to act on the answer without switching to another window.

The Kit MCP, listed in the Claude marketplace, connects Claude directly to his account on Kit, the email marketing service for creators. Kit's listing describes two steps that run together. First he asks questions about his audience, subscribers, broadcasts and performance. Then he takes action immediately: tagging subscribers, managing segments, drafting and scheduling broadcasts, or enrolling contacts in sequences, among other tasks. For the host, that could mean asking how a recent broadcast performed and then having a follow-up broadcast drafted and scheduled in the same conversation.